**Decision guide: when Claude API rate limits feel too tight**

Begin with the actual numbers. The Rate limits page in the Claude Console, at platform.claude.com/spending/rate-limits, lists the organization's current limits. For programmatic access, the Rate Limits API reads limits and sets workspace limits. Then pick the branch that matches the constraint.

**Input tokens per minute (ITPM) is the bottleneck and prompts repeat.** Use prompt caching, since cache reads are left out of the default ITPM count. Good candidates are conversation history, tool definitions, long context documents, and system instructions or prompts. An organization with 2,000,000 ITPM and an 80 percent hit rate could handle 10,000,000 input tokens each minute, made up of 2M uncached and 8M cached. Cached tokens are charged at the cache read rate, which is a fraction of the base input price and varies by model. Track the hit rate on the Console's Usage page (platform.claude.com/spending/api-usage).

**Output tokens per minute (OTPM) is the bottleneck.** The value of `max_tokens` is not what gets counted. OTPM tallies generated tokens in real time, so a high setting carries no rate limit penalty. Java and PHP name the parameter `maxTokens`, while C# and Go name it `MaxTokens`.

**Even the Scale tier is too small.** Limits above Scale belong to the Custom tier, and the route is to contact sales from the Rate limits page. On Claude Platform on AWS and on Claude Models on Google Cloud (Anthropic managed), click **Request higher limits** on that page if the option is shown.